A periodic access review has three possible actions: see who holds which role, change a role, or take someone out of the organization. For a Claude Console organization, the last two go to the Claude Admin API with an access token, so `ANTHROPIC_AUTH_TOKEN` is set and `ANTHROPIC_API_KEY` is unset first. The Python SDK maps the three actions to `list`, `update` and `remove` under `client.organization.users`, and a removal returns the member's `id`.

```python
client = anthropic.Anthropic()

for user in client.organization.users.list(limit=10):
    print(user.id, user.email, user.role)

client.organization.users.update("user_01WxYzAbCdEfGhJkMnPqRsTu", role="developer")

removed = client.organization.users.remove("user_01WxYzAbCdEfGhJkMnPqRsTu")
print(removed.id)
```